User scope, the Claude Code install option that enables a plugin for you in every project on a machine, carries across three surfaces on one computer: the terminal, the desktop app's local sessions, and the VS Code extension. All three read the same settings files. A plugin installed at user scope from the VS Code extension, for example, is also available in the terminal and in local desktop app sessions.